Proactive customer outreach, continuous documentation and comprehensive competitive analysis are cited as efforts that were once not economically viable but that maturing AI agent deployments are expected to open up. The same forecast holds that in 2026 the most value will go to organizations pursuing opportunities made possible only by compounding efficiency gains. Both predictions belong to the 2026 State of AI Agents Report, published on claude.com.